The effort level on the Claude API influences both how frequently Claude thinks and how long it thinks. Setting it lower reduces each, and since thinking tokens are billed as output tokens, spend goes down. The trade-off is that quality can drop on hard tasks. Developers should run their own prompts at several effort levels and compare the results.